**I use the Claude app for a bit of everything, from quick emails to the odd math proof. When is it worth touching the effort and thinking settings?**

Leave them alone for everyday tasks, where the defaults work well. Simple questions, basic information requests and general writing don't need extra effort or thinking, and lower effort stretches your usage further.

For complex tasks, raise the effort level (how thorough Claude is with each response), turn on thinking (reasoning before the response), or do both. These settings help most with mathematical calculations and proofs, competition-level coding challenges, comprehensive project planning, detailed document analysis and multi-step technical problems. In your case, the emails are fine on the defaults and the proofs are where higher settings help.